# The Always allowed list on a scheduled task's page

**Always allowed** is the list on a scheduled task's page in Claude Desktop on third-party (3P) that shows the task's lasting approvals, and the user can remove them there. Two approvals are missing from it. An **Allow for all tasks** approval for a plugin's own server can answer a run, and it's listed on the plugin's page. In version 19.56994.0 or later, the task also needs an approval to exchange files with a managed MCP server, and the task's page doesn't show that one.